A name such as -sam breaks the rules because it opens with a hyphen, sam--lee because its hyphen is doubled, a1 because it has only one letter, and sam1234567 because seven digits run together where six is the maximum. These limits belong to the format for a Claude username, the public @name on Claude (in beta on Ultra plans). Valid names run from 2 to 30 characters, use lowercase letters, numbers, and single hyphens, contain two or more letters, and begin and finish with a letter or number.